A trip-planning agent changes how hard Claude works partway through a chat by adding a per-message effort message to the history. The developer's own code retries refusals on Claude Opus 4.8 or Claude Sonnet 5, depending on the requested model, and she needs to know whether that message goes along.

Neither Claude Opus 4.8 nor Claude Sonnet 5 has per-message effort. The handling depends on whether she sends a credit token, which redeems fallback credit:

| Retry | What to do |
| --- | --- |
| No token, either model | Omit the message |
| Token, Claude Opus 4.8 | Keep the message |
| Token available, Claude Sonnet 5 | Omit the message and the token |

One more branch belongs in her code. If a retry returns a 400 error for the message, she leaves out both the message and the token.